**Q: My manager wants a short answer on why we'd use MCP in our Claude app. What really changes for us?**

What changes is who does the work. With Model Context Protocol (MCP), someone else has already implemented the tools that Claude needs for an external service and packaged them in an MCP server. Your team connects to those servers instead of maintaining a complex set of integrations itself. Suppose your app answers questions about GitHub. Building it alone means writing, testing and maintaining the GitHub tool schemas and functions in-house. Using an MCP Server for GitHub leaves the heavy lifting of connecting to that service with the server.